The "one capability per task" check in the eval-audit-and-sweep audit checklist, from Anthropic's "Picking the Right Model" workshop, asks whether a failing task tells you what failed. A task that requires retrieval and reasoning and formatting to pass will show 0 whenever any one of those breaks, which makes the score undiagnostic. The checklist accepts such tasks as fine for a headline end-to-end number, but says to flag them when the user wants to know why systems differ.